**Waiting on a human reviewer without an open connection in Claude Managed Agents**

Streaming a session while a person reviews an escalation keeps an HTTP connection open, which doesn't scale and doesn't survive process restarts. Production apps on Claude Managed Agents avoid this by having their server notified when the session needs attention. That notification is a webhook, set up in the Console, and the event used for human-in-the-loop work is `session.status_idled`. A separate webhook event, `session.budget_reached`, exists as well.